When the desktop app's download of Claude Code fails, a restart isn't needed to get a second attempt. The app retries without being asked, and it does so within minutes of the failure. Earlier versions held off until the app was restarted. The automatic retry was one of the general improvements in Claude Desktop v6.28899.2, dated 2026-11-19.